**Server errors from a started fallback attempt**

Server-side fallback is a Claude API beta in which another model takes over a request that the requested model refused. It doesn't hide failures in the second model's run. After the fallback attempt has started, any server error from it is returned to the caller exactly as it would be on a direct request to a model. This differs from a fallback model that is rate limited or overloaded, whose 429 or 529 error isn't returned; the earlier refusal is returned instead.